**Questions and Answers: New Matters and Records with Mitratech Legal**

*Can Claude start a TeamConnect matter from a document?*
Yes, according to the Claude marketplace listing for the Mitratech Legal plugin. It says Claude can prepare a new matter in Mitratech TeamConnect from a document, and it names a complaint and a demand letter as examples.

*Is matter preparation the only way Claude adds information?*
No. The same listing says Claude can also create records and update fields.

*Which of the plugin's tools deal with records?*
The set includes `create_record`, `delete_record`, `create_matter_involved` and `change_project_phase`. Alongside them are `get_record`, `get_record_subresource` and `get_record_categories`, as well as `get_document_content` and `find_contact_identity`.

*Are there tools for fields, categories and lookup tables?*
There are. For custom fields, the plugin offers `get_custom_field_definitions` and `get_custom_fields`. It has `get_category_definition` for categories, and `list_lookup_tables` and `get_lookup_items` for lookups.

*What about project types, object types, rules and search views?*
Those names appear in `list_project_types`, `get_project_field_catalog`, `list_object_types`, `get_rule` and `get_search_view`.

*What must an organization have before anyone can use the plugin?*
Two things are required. One is TeamConnect with the ARIES™ module. The other is an MCP server, which the user's ARIES administrator sets up.

*Where are the setup instructions?*
The listing points to docs.aries.ai/claude for the setup steps.